The initiating-coverage skill, part of the equity-research plugin in Anthropic's anthropics/financial-services GitHub repository, includes a quality control checklist that sets the layout of the XLS financial model delivered with an initiation report. The workbook is to have 15+ tabs. The checklist names them as Executive Summary, Assumptions, Historical Financials, Revenue Model, Operating Expenses, Income Statement, Balance Sheet, Cash Flow, Supporting Schedules, DCF Valuation (discounted cash flow), Comps Analysis (comparable companies), Precedent Transactions, Scenarios, Sensitivity Analysis and Charts.